**Troubleshooting: errors from the Admin API's Get Tunnel Certificate endpoint**

*Applies to:* the deprecated beta endpoint of the Claude Admin API that reads one MCP tunnel certificate, `GET /v1/organizations/tunnels/{tunnel_id}/certificates/{certificate_id}`.

**Symptom.** The call returns an error status instead of a certificate.

**What success looks like.** A working request gets status 200 and a `BetaOrganizationTunnelCertificate` object. The example of that object carries the fields `id`, `tunnel_id`, `type`, `fingerprint`, `created_at`, `expires_at` and `archived_at`.

**Step 1: read the error code in the body.** This endpoint has one specific error code, `sandbox_egress_restricted`, which arrives with HTTP status 403. The code is the value of `error.details.error_code` in the response body, so inspect that field instead of relying on the status number alone.

**Step 2: consider the general errors.** Every method can also return the general HTTP errors of the API. A failure without `sandbox_egress_restricted` in `error.details.error_code` may be one of those.

**Step 3: check the header and scope.** Existing integrations continue to work on this path with the `mcp-tunnels-2026-05-19` value in the `anthropic-beta` header and the `org:manage_tunnels` scope. Confirm that the request uses that pairing.

**Step 4: remember the deprecation.** The pairing in step 3 is supported only during the migration window, and the endpoint will be removed afterward. Its replacement is `/v1/tunnels` on the Claude API.